**`inferenceBedrockProfile` in Claude Desktop on 3P**

`inferenceBedrockProfile` sets the AWS named profile that Claude Desktop on 3P (third-party inference) uses for inference credentials when the provider is Amazon Bedrock. It is a string key, labeled **AWS profile name**, and has been available since version 1.2581.0. In the **Bedrock credentials** card of the in-app configuration window, the field is shown for the **Cloud vendor profile** credential kind, and `claude-desktop` is an example value.